Hannah inherited a valuation workbook with many tabs from a colleague who left. While she updates it after an earnings report, Claude mentions a particular cell, and she starts clicking through sheets by hand to find it.

In Claude for Excel, the reference itself takes her there. When Claude flags a cell such as Assumptions!C7 (cell C7 on the Assumptions tab) in the sidebar, Hannah clicks the reference and Excel jumps to that cell.

She should check the number before agreeing to change anything. If Claude says that Assumptions!C7 holds an FY28E gross margin of 43.0% and that management gave no guidance for that year, Hannah clicks through, looks at the value in the cell, and then decides whether to keep it or change it. In this post-earnings workflow, the decision on what moves in the model is hers.